Starting a tool that sorts tenants' maintenance messages for a property manager, a Ruby developer finds two snippets online that put the reply's shape in differently named fields. One of them also adds a special header.

The current field for JSON outputs on the Claude API is `output_config.format`, and it needs no beta header. The other snippet uses `output_format`, the deprecated field from the structured outputs beta, which returns a 400 error unless the `structured-outputs-2025-11-13` header comes with it. New code belongs on the current field, shown here with the Anthropic Ruby SDK:

```ruby
client = Anthropic::Client.new

class RepairRequest < Anthropic::BaseModel
  required :unit, String
  required :problem, String
  required :urgent, Anthropic::Boolean
end

message = client.messages.create(
  model: Anthropic::Model::CLAUDE_OPUS_5_6,
  max_tokens: 1024,
  messages: [{
    role: "user",
    content: "Extract the repair request: Unit 4B, the kitchen tap is leaking badly."
  }],
  output_config: { format: RepairRequest }
)
```

The parsed object is in `message.parsed_output`.